An application that calls Claude Opus 5.5 through Converse on Amazon Bedrock (bedrock-runtime) can't continue a paused turn with a resumption token, the value that lets a later request pick up where a response stopped. That capability belongs to the Resumable Messages beta, which on bedrock-runtime is limited to one way of calling the model. To use it, the application has to send its requests through InvokeModel, and outside AWS GovCloud.